**Q: After I create a Claude Tag Bundle credential, will the response echo my token so I can confirm that it saved correctly?**

No. A successful call to the beta Claude Tag endpoint `POST /v1/organizations/claude_tag/bundles/{bundle_id}/credentials` returns HTTP 200 with a `bundle_credential` object, and for a bearer credential `auth.headers` shows only each header's `name`, never its value. A response looks like this:

```json
{
  "id": "apc_01SvpyRQK3nN6eH9uhRA7n1q",
  "allowed_hosts": ["api.example.com"],
  "auth": {"headers": [{"name": "Authorization"}], "type": "bearer"},
  "bundle_id": "capp_011CZkZjLP1cWxj5EtMmdgbq",
  "created_at": "2026-12-09T18:00:00Z",
  "display_name": "Internal billing API",
  "last_used_at": null,
  "path_prefixes": ["/api/v1/"],
  "read_only": false,
  "type": "bundle_credential",
  "updated_at": "2026-12-09T18:00:00Z"
}
```

The `id` starts with `apc_` and identifies the credential, while `bundle_id` names the Bundle that holds it. `last_used_at` is null when the credential was never sent.